**Reading model lifecycle and capabilities with the Anthropic Go SDK**

*I keep a hand-written table of which Claude models support what, and I'd love to stop. Does the Go SDK surface lifecycle or capability info from the models endpoint?*

Much of it was added in October 2026. In version 1.79.0 of the Anthropic Go SDK (2026-10-07), `/v1/models` gained lifecycle stage fields plus a filter on lifecycle stage, and model objects gained `line`. That release also extended model capabilities to cover web search and code execution support, and added `disabled` to the thinking types listed there. About a week later, 1.82.0 (2026-10-15) added `between_tools` to those same thinking types in model capabilities. Use 1.82.0 or newer to get all of these additions.